# Five mistaken beliefs about launching an MCP tunnel on Kubernetes

An MCP tunnel in Claude Enterprise exposes your MCP servers to claude.ai as custom connectors. The following assumptions lead to incomplete or incorrect launches.

**"A pod in the list is a healthy pod."** Look at the `READY` column. A healthy deployment has `2/2` on each gateway pod:

```bash
kubectl -n mcp-tunnel get pods -l app.kubernetes.io/component=gateway
```

**"Ready pods plus `relay authenticated` means we're done."** That log message shows that Anthropic accepted the connect token, and nothing more. The tunnel domain could still be wrong and the certificate could still be bad. A real tool call through a connector is the only check that excludes both.

**"Whoever deployed the chart can add the connector."** Steps in claude.ai belong to an Owner or Primary Owner. The engineer supplies three inputs: the connector URL, the authentication settings to select, and any OAuth client ID.

**"The standard add-connector steps always apply."** They change when the OAuth authorization server is inside your network or its source-IP allowlist blocks Anthropic. If that authorization server has no route on the tunnel, you set up OAuth sign-in in their place. If it has a route but no split metadata has been published, you set the **Tunnel OAuth configuration** in their place.

**"A new install needs new connectors."** When you deploy another install of a tunnel that already exists, skip every server that has a connector, since each MCP server takes one. The test is still required. Keep repeating the tool call until the log of the new install's own proxy, `mcp-proxy`, contains `request completed` with status `200` or `202`.